Basis is a column in the Claude for Manufacturing machining data that labels every setup and tool-change figure as `measured` or `assumed`. Whenever an assumed figure accounts for a variance, it is named; the plugin's config-profile contract says this is what makes a 36% gap traceable to a guessed tool-change time rather than a mystery. An estimator's ballpark is always `assumed`. It is never recorded as measured merely because it was typed with confidence.